**What checks the rules that Claude compiles**

Rules that Claude writes from policy prose in the Claude Cookbook content moderation pipeline are checked by a static validator, and that validator drives the compiler's repair loop. Although the compiler functions come from `pipeline.py`, the checker sits in `engine.py` with the rule engine, under the name `validate_document`. The Python imports show the split:

```python
from engine import evaluate, validate_document
from pipeline import compile_policies, compile_single_rule, extract_fields
```